A dashboard that lists the threads of a Claude Managed Agents (beta) session can separate advice consultations from subagent work using fields in the thread list. A consultation's thread hangs off the primary thread, which `parent_thread_id` shows. It also reports the advisor model the developer configured, inside an `agent` field shaped as `{"type": "advisor", "model": ...}`. A thread with these values is an advisor thread, in which the primary thread's mid-turn consultation ran.